**Securing Claude agents: access, runtime and enforcement**

Removing standing credentials from Claude agents, so that they reach databases, cloud services and SaaS APIs through secretless, just-in-time access with every action audited, is the role of Akeyless Security. Real-time enforcement and visibility for Claude in browsers, containers and endpoints comes from Bay. A single control plane for supply-chain governance, posture management and real-time runtime protection over endpoint, cloud and SaaS agents is what Air supplies. All three are listed as Claude Compliance API integrations.